The Zoom plugin is a Claude plugin for planning, building and debugging Zoom integrations. It lives at `partner-built/zoom-plugin` in the GitHub repository `anthropics/knowledge-work-plugins`. Among its skills is `video-sdk`, which contains a Swift example titled "iOS Session Join Pattern". Relative to the plugin's folder, that example is stored at `skills/video-sdk/ios/examples/session-join-pattern.md`, and it shows an iOS function that joins a Zoom Video SDK session.